Questions about data privacy in an account on a Team or Enterprise plan are best taken to someone inside the member's own organization. For these plans, which Anthropic groups under the name Claude for Work, members are encouraged to get in touch with the organization's account owner, or with its account owners if there is more than one.